**Q: I'm defining a type for the response of the Claude compliance call that returns a project document's metadata. What are all the top-level fields?**

There are eight. `GET /v1/compliance/apps/projects/documents/{document_id}/metadata` in the Claude API returns `id`, `claude_project_id`, `created_at`, `filename`, `md5`, `mime_type`, `size_bytes` and `user`. A 200 response has this shape:

```json
{
  "id": "id",
  "claude_project_id": "claude_project_id",
  "created_at": "2019-12-27T18:11:19.117Z",
  "filename": "filename",
  "md5": "md5",
  "mime_type": "text/plain",
  "size_bytes": 0,
  "user": {
    "id": "user_01WxYzAbCdEfGhJkMnPqRsTu",
    "email_address": "jane.doe@example.com"
  }
}
```

Type `size_bytes` as a number and make `user` nullable, since it is either an object or null. Your type needs no content field, because this endpoint omits the document text.